**Our admin form caps Claude Tag Bundle instructions with a 10,000-character limit. Does that match what the server enforces?**

Not quite, because the server counts bytes. In the Claude Tag API (a beta for Claude Enterprise organizations only), Update Bundle returns `400` when the text in `instructions` (`Instructions` in C# and Go) is longer than 10,000 bytes of UTF-8. Characters that encode to several bytes use up that allowance faster, so a form that counts characters can pass text that the API refuses. Measure the encoded size instead, as in this Python check:

```python
text = "Reply in the thread."
fits = len(text.encode("utf-8")) <= 10_000
```

Text that the API accepts replaces the Bundle's instructions exactly as you sent it. Nothing is trimmed, so leading and trailing white space is stored too.